A railway station's information screen uses a hand-written parser for Claude's streamed replies, and now and then it fails partway through a sentence. The parser assumes that once a block of text has opened, every event until it closes carries more text.

Messages API streams, sent as server-sent events, can include a `ping` event in the middle of a content block. In Anthropic's web search example on Claude Opus 5.6, one sits between two `text_delta` events of the first text block:

```sse
event: content_block_delta
data: {"type":"content_block_delta","index":0,"delta":{"type":"text_delta","text":" the current weather in New York City for you"}}

event: ping
data: {"type": "ping"}

event: content_block_delta
data: {"type":"content_block_delta","index":0,"delta":{"type":"text_delta","text":"."}}
```

The ping's data is just `{"type": "ping"}`, with no `index` or `delta` to read. The parser should check `type` first, skip pings, and leave the current block open, because the text continues afterward under the same `index`.